**Q: My Claude response streamed for four minutes, and I sent the follow-up three minutes after it finished. That's inside the five-minute window, so why wasn't the prompt cache reused?**

The clock started earlier than you think. With prompt caching on the Claude API, the lifetime is measured from the start of the request that writes or reads the cache entry, and the end of the response plays no part. Generation time therefore uses up the lifetime. Under the default 5-minute lifetime, a response that streams for 4 minutes leaves about 1 minute after it completes for a follow-up to start and reuse the same prefix. Your second request began roughly seven minutes after the first one started. A 1-hour cache duration is available at additional cost if this pattern is common.